**How Claude learns whether more output is coming from a tool call**

When an application returns output for a tool call, the Claude API needs to know whether the call stays open, ended normally or ended in an error. A call that will accept further results is marked `running`. One that is over is marked `completed`, or carries no marker at all. One that broke is marked `failed`, which means what `is_error: true` means. The marker is the `status` field of the `tool_result` block, and it is never combined with `is_error`:

```json
{
  "type": "tool_result",
  "tool_use_id": "toolu_01",
  "content": "227 passed, 1 failed: test_login",
  "status": "completed"
}
```